`IZoomVideoSDKDelegate` is the callback interface through which the Zoom Video SDK for Windows hands raw audio to an application. Its `onMixedAudioRawDataReceived` callback delivers the combined audio of all participants, while `onOneWayAudioRawDataReceived` delivers audio from a specific user and passes that user as a second argument. The Zoom plugin's Raw Audio Capture example overrides both, passing the data to its own `AudioCapture` object:

```cpp
void onMixedAudioRawDataReceived(AudioRawData* data) override {
    m_audioCapture->OnMixedAudio(data);
}

void onOneWayAudioRawDataReceived(AudioRawData* data,
                                   IZoomVideoSDKUser* user) override {
    m_audioCapture->OnUserAudio(data, user);
}
```